**Timestamps of `anthropic_beta_tunnel_certificate`**

`anthropic_beta_tunnel_certificate`, the Anthropic Terraform provider's resource for a tunnel's CA certificate, exposes three read-only timestamps, each an RFC 3339 datetime string. `created_at` records when the certificate was registered. `expires_at` gives the time at which it expires, or `null` if it does not expire. `archived_at` shows when it was archived, and is null if the certificate is still in the trusted set.